**Example: customizing the /nda-triage skill in a Claude Cowork plugin**

`/nda-triage` is the skill named in this example prompt for customizing an installed Claude Cowork plugin:

```
Here are our last three red-lined NDAs. Update the /nda-triage skill in this plugin so the format and tone match these.
```

The prompt supplies real work samples, identifies the skill to change, and states what should match: format and tone. Claude adapts the plugin in place.